**Q: 404 on `/v1/organizations/connectors/{connector_id}/rbac_roles`. URL is right. Why?**

Check your headers first. The List Connector RBAC Roles endpoint belongs to the beta Connectors API for Claude Enterprise organizations, and each request must include this header:

```
anthropic-beta: ce-connectors-2026-09-16
```

Leave it out and the response is `404`, exactly as if the endpoint did not exist, so a missing header looks the same as a mistyped path. The header is required on every call, including follow-up requests for later pages. If it is present and you still see `404`, look at any `organization_id` you passed: an organization your key may not read, or one where the Connectors API is not available, also returns `404`.